A plant that needs to quote make-to-order jobs, write up nonconformances and 8Ds, diagnose breakdowns or report its morning numbers can find skills for those tasks in a twelve-skill plugin kept in Anthropic's claude-plugins-official repository on GitHub. That plugin is Claude for Manufacturing. Anyone adopting it should note the README's warning: it is a reference implementation offered as is with no warranty, nobody actively maintains or monitors it, and contributions are not accepted.